After weeks of rewording her instructions, a product lead at a fintech company sees only small gains and wonders where else to put her effort. The Kepler team's experience, described in Anthropic's April 30, 2026 article, points to what surrounds the model. Kepler, whose pipeline used Opus 4.7 and Sonnet 4.6, found that Claude produced better results when given precisely defined tasks enhanced with structured domain knowledge, definitions, and hard boundaries on what to resolve versus what to escalate. CTO John McRaven put it this way: "In finance, the model can't be the whole system." Kepler treats the model as one stage in a pipeline whose job is to hand it exactly what it needs to succeed at that stage. He added, "Prompt engineering optimizes a call while content engineering optimizes the system around it."